**Before I install it: what can the Supabase plugin for Claude Code actually do day to day?**

Its marketplace listing names several key features. On the database side, the plugin executes SQL queries and supports table design with migration tracking. It also generates TypeScript types from your database schema. For operations, it creates and manages Supabase projects, retrieves logs for debugging, and deploys Edge Functions. The listing's sample prompts correspond to these features: "Generate TypeScript types for my database schema" uses type generation, "Show me the logs for my Edge Functions" uses log retrieval, and "Create a new migration to add an email column to the users table" is an example of schema work through a migration.